**Status line links that won't click in Terminal.app, SSH or tmux**

Links in a Claude Code status line can't be clicked in Terminal.app, which has no support for clickable links. They may also stop working over SSH or inside tmux, where the configuration can cause the underlying escape sequences to be stripped. In iTerm2, Kitty and WezTerm the required capability is present. That capability is support for OSC 8 hyperlinks, so verify that your terminal has it.